**Letting a Claude Desktop SSH session pass through a jump host**

A connection that goes through an intermediate machine is refused when the organization's allowlist has no entry for that machine. Before changing anything, read the warning that Anthropic gives on jump hosts and the allowlist. Then open the error card's details and take the name that comes first. In this example it is `bastion.corp.example.com`, not `build01`:

```text
SSH host "bastion.corp.example.com" is not allowed by your organization's managed settings. It is a jump host on the way to "build01".
```

That name is the entry to add to `sshHostAllowlist`.